An operations manager at a firm is comparing add-ons for Claude. Her colleagues have asked about bank statements, timelines and drafting, and she needs a complete inventory of what one candidate offers before she reports back.

The candidate is Mary, a Claude Marketplace plugin for organising, extracting, drafting and verifying the facts of a matter. Its listing names 17 tools:

```
analyze_bank_statements
ask_fact_explorer
assistant_reply_to_elicitation
assistant_wait_for_run
create_chronology
draft_document
export_workspace
get_audit_trail
get_document_index
get_draft_templates
get_matter_summary
get_workspace
query_workspace
render_search_results
render_workspace
search_matters
search_workspaces
```

Going by the names, she matches her colleagues' three requests to `analyze_bank_statements`, `create_chronology` and `draft_document`, and she notes `get_draft_templates` beside the last one. She also counts five names that mention workspaces: `export_workspace`, `get_workspace`, `query_workspace`, `render_workspace` and `search_workspaces`. Two others, `get_matter_summary` and `search_matters`, refer to matters.